**Stopping early when intervention details are missing**

Sections 8-11 of a protocol are not to be drafted until the intervention details in Sections 6-7 have been generated. For that reason Claude is instructed to start by opening `waypoints/02_protocol_metadata.json`, confirming that `step_3_status` reads "completed", and checking that the files for Sections 1-5 and for Sections 6-7 are present. When Step 3 is unfinished, the instruction is to display an error that says "Please complete Step 3 first to generate intervention details (Sections 6-7)." and then exit. This gate opens Step 4 of the clinical-trial-protocol skill in Anthropic's life-sciences repository.